A sales enablement lead posts in the team chat asking everyone to use approved messaging and to "please refer to" the brand guidelines. Nobody can tell what changed. The brand-voice-enforcement skill in Tribe AI's Brand Voice plugin rewrites this kind of reminder in its internal Slack message example, built on a fictional company.

The enforced version says the competitive positioning section was updated and lists two changes: against a competitor, lead with implementation speed ("3 weeks vs. their 3 months"), and against the status quo, use a new statistic on pipeline lost to timing. It closes with "Updated doc is pinned in #sales-enablement. Questions? Tag me."

Three voice attributes explain the rewrite. Direct supplies specific changes instead of a vague pointer. Data-driven supplies concrete differentiators with numbers. Approachable supplies a casual, helpful tone suited to Slack. The lead would insert her own changes and figures.